Is the design team at a fashion label actually using the claude.ai projects set up for each collection, or mostly working in loose chats and sessions? A developer has the cost per collection and needs the project share of each total.

In the Usage and Cost Analytics API, add `claude_project_id` as a second grouping next to the tag. In the Python SDK:

```python
client = anthropic.Anthropic()

rows = client.beta.organization.analytics.cost.list(
    starting_at="2026-12-01T00:00:00Z",
    ending_at="2027-01-01T00:00:00Z",
    group_by=["tags.claude_apps[cost_code]", "claude_project_id"],
    limit=1000,
)
```

For each tag value, add up the rows that have a project ID. That sum, in cents, is the part of the value's cost that comes from projects. The label's own tag key replaces `cost_code`, and `ANTHROPIC_API_KEY` holds an Analytics API key. Check the limits on grouping by `tags.claude_apps` before adding this dimension. Reports with chat and session tags are in beta for eligible Claude Enterprise organizations.